Two teams at a game studio share a dialogue-writing tool on Microsoft Foundry. One team uses Claude Opus 4.7 and likes that it reasons at length only on tangled plot questions. The other team plans to copy that setup, but its Foundry option is hosted on Azure rather than on Anthropic.

The per-request reasoning is adaptive thinking, and its model support on Foundry depends on the hosting option. Foundry hosted on Anthropic lists the Claude Fable models (5.2, 5.1, 5), the Claude Mythos models (5.2, 5.1, 5), Claude Opus 5.6, Opus 4.7, Opus 4.6 and Claude Sonnet 4.6. None of those is listed for Foundry hosted on Azure.

The second team can use the Anthropic-hosted option, or choose a model listed for both, such as Claude Opus 4.8 or Claude Sonnet 5.6, and call the Messages API with `thinking` set to `{"type": "adaptive"}`.